To offer Claude a search function that takes one mandatory string argument called `topic`, a developer has to state what the function is called, what it is for and what input it accepts. Those three pieces go under `name`, `description` and `input_schema`, with the argument listed in `properties` and again in `required` inside a schema of type `object`. The result is a tool definition, shown here as the fake `web_search` tool from the Claude Cookbook "Tool choice" notebook, which performs no real search:

```json
{
  "name": "web_search",
  "description": "A tool to retrieve up to date information on a given topic by searching the web",
  "input_schema": {
    "type": "object",
    "properties": {
      "topic": {"type": "string", "description": "The topic to search the web for"}
    },
    "required": ["topic"]
  }
}
```